Step 13, Maintain the agent, is the final step in the playbook of Anthropic's forward deployed engineering (FDE) team. The team recommends naming an owner for the agent before it goes live, usually the tech lead for the use case along with the lead subject matter expert (SME lead). The owner keeps the runbooks, eval suite, prompts, and rollback procedure current, which allows people other than the original build team to run and change the agent.